`Messages`, the conversation field on `BetaMessageBatchNewParamsRequestParams` in the Claude Go SDK, holds `BetaMessageParam` values. That struct describes a single request inside a beta Message Batch, meaning a group of Messages API requests processed asynchronously through `client.Beta.Messages.Batches`. The standard struct, `MessageBatchNewParamsRequestParams`, fills the same field with `MessageParam` values instead.

```go
var msgs []anthropic.BetaMessageParam // fill with the conversation

p := anthropic.BetaMessageBatchNewParamsRequestParams{
    MaxTokens: 16000,
    Messages:  msgs,
}
```